Who do you ask when an organization you used to read through the Compliance API's Security posture endpoint can no longer be read? Start with someone who has access to the Security posture page, and find out whether it was turned off for the organization. Your Anthropic representative comes next if it was not, since the organization might be deleted, or your access, Security posture, or the endpoint might have ended for it. Take this step once; its trigger is an earlier 200 followed by a 404 on several consecutive runs.